**The competitor record in asset-comps**

Comparing drugs requires a reference point, so the enumeration phase of asset-comps, a skill in Anthropic's anthropics/life-sciences repository, starts with the drug under study, called the subject asset. The skill directs Claude to establish its company, target, mechanism, stage in the indication and region, key clinical data and any stated development timeline from sources rather than from memory, because tiering and all later comparisons depend on them. An asset that can't be identified halts the work: Claude is to ask the user or, when the run is unattended, explain in `iteration_notes` in `progress.json` and end the run.

Each competitor then gets a record holding its drug name (generic, and brand if applicable), company or sponsor, target and mechanism class, development stage and category. The stage is the one in the subject asset's indication and the region it applies to, recorded with its source. A higher stage in another indication or region is kept separately, so a drug that is marketed elsewhere but in Phase II here reads as Phase II.

The category is one of six values, where SOC stands for standard of care: `same_target`, `target_specific_soc`, `baseline_soc`, `adjacent_mechanism`, `other_pipeline` and `withdrawn_failed`.

Licensed and partnered programs create a risk of double counting, since one molecule can carry a different code name and sponsor in each region. The skill records these as `aliases` so the molecule is counted once. The list also extends to generics and biosimilars of the SOC that could arrive before the subject asset's likely launch, and to programs from private companies and academic sponsors. Those sponsors often have no public filings, so their programs are sought in conference abstracts, sponsor pipeline pages and recent review articles.